**Q: We built a plugin in-house and I want Claude to load it in Slack through a Claude Tag Bundle. Where do I get the identifier to pass in?**

Get it from the Plugins API. List plugins with the filter `owner_type=organization`, which returns the ones your organization published, and take the `id` of the plugin you want. Plugin IDs start with `plugin_`, and the lookup needs the `read:plugins` scope on your Enterprise Admin API key. That ID is what you add to the plugin list of the Bundle, the object that gives Claude tools in Slack. Having a valid ID isn't always enough: the Claude Tag API (beta, Claude Enterprise only) sets conditions for adding plugins and rejects any plugin that fails them.